Security posture, in Claude's Compliance API, is the current results of most of an organization's security controls, together with the attestations that the response shows. A Compliance Access Key reads it with the `read:compliance_org_data` scope. That scope alone does not reveal who made an attestation. The attester is a user ID, available where the endpoint returns it, and reading it takes `read:compliance_user_data` in addition to `read:compliance_org_data`.